**A large monitor adds two jobs to a computer use executor**

When the display is bigger than the model's image limits allow, the application has work on both sides of a Claude API call. On the way in, it reduces the screenshot or zoom image until it fits, since an oversized one is refused and never shrunk automatically. On the way out, it converts Claude's click coordinates from screenshot pixels to screen positions using the factor it applied. This division of labor is a migration item for anyone moving from an earlier computer use version to `computer_toolset_20260801`.